Planning an international expansion into a new country with the Employment Legal plugin for Claude begins with several tasks: gathering intake, framing the choice of EOR (employer of record) vs. entity, drafting cross-functional questions and surfacing flags specific to that country. These opening tasks are handled by a single skill in the plugin, which is named `expansion-kickoff`.